**I'm writing a parser for Compliance API session transcripts. Do I need handlers for thinking blocks and images?**

You can skip those handlers. Session transcripts from Anthropic's Compliance API hold three things only: user prompts, assistant responses, and tool activity. Thinking blocks are omitted, and so are images and other binary content.

One detail matters for your parser. In transcripts of local sessions, which run on users' machines, a placeholder `text` block appears at the spot where binary content was left out. A `text` block in a local transcript can therefore be a stand-in for an omitted image rather than something the user or Claude wrote.